The term streaming refusal describes what happens when Claude's safety classifiers stop a response in progress because it might violate policy. These classifiers examine the output while it is being streamed, so part of the text may already be visible to the user by the time they act. The Claude API has no way to retract events that it has sent. Cleanup falls to the app, which throws away the partial text and puts a message in its place.